**Listing ownership in Anthropic's directory**

A listing in Anthropic's directory, the catalog of plugins and connectors inside Claude, belongs to the organization it was submitted from. For a plugin bundle, meaning a plugin folder submitted from a GitHub repository, the first organization to submit a given repository folder holds that listing. The developer portal refuses a second organization's submission of the same folder. Developers should therefore submit from the organization that is meant to own the listing long term.